How can a ski-rental company's back office tell that its inventory agent is holding for a go-ahead? The developer currently guesses from a timer: thirty silent seconds triggers an alert. Claude Managed Agents marks the pause on the tool call itself. In the PHP SDK, a call is waiting for the client's decision when an `agent.tool_use` or `agent.mcp_tool_use` event from the session's stream has `evaluatedPermission` equal to `'ask'`:

```php
if (in_array($event->type, ['agent.tool_use', 'agent.mcp_tool_use'], true)
    && $event->evaluatedPermission === 'ask') {
    // paused: decide, then send a tool confirmation for $event->id
}
```

Two permission policies lead here. One is `always_ask`. The other is `auto`, when it reaches no determination for the call, so an agent on `auto` needs this check as well. Testing both event types covers MCP tools too. When nobody is watching the run, the answer to send is `deny`.